Batch size in the Claude API's Message Batches API has two ceilings, one on count and one on data volume. A batch, meaning one group of Messages API requests submitted together for asynchronous processing, holds up to 100,000 requests or 256 MB. A workload that goes past either figure has to be divided among several batches, each of which stays within both limits.